The approximate writing speed that the API passes to Claude Opus 5.6, through a short note in the system prompt, serves as the model's basis for rough time estimates. When the estimate concerns a task given to the model, it usually assumes that Claude Opus 5.6 does the work itself. The note can also surface in output, because the model might mention its speed or repeat the note.